Mid-conversation system messages do not require the beta client in the Anthropic C# SDK for the Claude API. The same is true of request and response headers, search results, citations and vision. The SDK has two message paths, and `client.Beta.Messages.*` is the one for beta features. Each of the features named here is reached on the other path, the non-beta `client.Messages.*`.

```csharp
// Non-beta path for these features
client.Messages.Create(new MessageCreateParams { ... })
```